Some browser tasks cannot be finished without a sign-in, and a sign-in calls for a password. Since July 16, 2026, Claude on Mac has had a beta way to complete such tasks with logins stored in 1Password, while the password stays unseen by Claude. Anthropic announced the capability on that date as a 1Password integration for Claude.